**I scheduled a compaction, and `await runner` gave me a summary where I expected Claude's final answer. Is that a bug?**

That is expected behavior in the Anthropic TypeScript SDK's tool runner with the `compact-2026-09-04` beta. If you call `runner.compactBeforeNextTurn()` and the current turn turns out to be the last one, the runner still compacts the conversation, and then it stops.

When a summary comes back in that situation, the compaction response is the last message the runner receives. Both `await runner` and `runner.done()` therefore resolve to it. You can recognize it by its stop reason:

```ts
const last = await runner;
if (last.stop_reason === 'compaction') {
  // the run ended on the compaction response
}
```